A developer searching for an Agent SDK package for PHP will not find one, since the Agent SDK is unavailable in that language. Tool use with Claude runs through the official Anthropic PHP SDK. On Amazon Bedrock's `MantleClient` and Microsoft Foundry's `Foundry\Client`, that means writing the manual tool loop, because neither class exposes `->beta` through at least version 1.22.0. On a client that does have `->beta`, the beta helper to call is `$client->beta->messages->toolRunner()`.